# Troubleshooting git failures on a Claude Code self-hosted runner

These entries cover runners in a Claude Code self-hosted environment, the public beta on Team and Enterprise plans that runs cloud sessions inside your network.

## `git commit` fails with `Please tell me who you are`

Git has no identity, and the session can't make progress until it has one. If you manage git config in your image instead of starting the runner with `--configure-git`, add the identity at system level, which covers any user the runner process runs as:

```dockerfile
RUN git config --system user.name "Claude" && \
    git config --system user.email "noreply@anthropic.com"
```

A bot identity of your own is equally valid, and the runner leaves it in place.

## Git refuses to operate on a checkout directory

Compare the uid that owns the directory with the uid of the runner process. When they differ, git won't work on the checkout. Mark the directories as safe in the Dockerfile:

```dockerfile
RUN git config --system --add safe.directory '*'
```

## Repository preparation fails after several attempts

Either the git host rejected the runner's credential or no credential was configured. The runner retries a few times, then fails preparation if the repository is the one that the session pushes its results to. A repository that the session only reads from is treated differently: in some cases the runner skips it instead of failing.

## The runner exits at startup with `--configure-git` set

Check the git version on the runner host. The flag turns on SSH-format commit and tag signing through Anthropic's signing service, and that requires git 2.34 or later. The runner tests for this as it starts and exits with an error on anything older.